**Unfinished strict tool call: four properties**

An unfinished strict tool call is a streamed Claude API call, to a tool with `strict: true`, that ends after the client has already received part of it. Its `tool_use` block, the block holding the tool's name and input, stays open and gets no `content_block_stop` event. The input is cut short. No other block comes after it. Finally, the block has to be left out of the next request you send.